A site reliability engineer at a food-delivery company keeps her team's monitoring in Grafana Cloud. When checkout slows down on a Friday evening, she wants to ask questions about the system in a conversation with Claude and have it reach the live data.

The Grafana Cloud plugin, listed in the Claude marketplace, is meant for this. It connects Claude directly to a user's Grafana Cloud stack. According to the listing, the connection covers three kinds of work. The first is querying four types of data: metrics, logs, traces, and profiles. The second is investigating incidents. The third is acting on dashboards and alerts, so the plugin goes beyond reading data.

She adds it with the "Add to Claude" link on the marketplace listing. A Grafana Cloud account is required, along with the Assistant Cloud MCP User role and an administrator's acceptance of the Grafana Assistant terms and conditions.